**Claude Fable 5.2 in the advisor role only**

`claude-fable-5-2` can be adopted as an advisor without touching the executor, the model that requests the advice. Put it in the `model` of the advisor tool definition (the advisor tool is in beta) and leave the executor's model ID alone:

```json
"model": "claude-fable-5-2"
```

All executor models accept it. Two cautions apply. A Claude Fable 5.2 advisor's advice is returned encrypted, which matters to any code that reads the advice text. The new value also edits `tools`, so introduce it in new conversations.